A karaoke-playlist app is getting a new host character, and its developer wants to store the character's prompt, model and tools once and reuse them for every party. He keeps a small request builder in which each Claude feature lists the headers it needs, and the entry for this job is still blank.

The feature is the agent configuration in Claude Managed Agents. An agent is a reusable, versioned resource, created once and referenced by ID whenever a session starts. Because agent configurations are in beta, requests that work with them need a beta header, which is how Claude Platform opens a feature before it joins the standard API. The value is `managed-agents-2026-04-01`. It is the only beta header listed as required for agent configurations, so his entry for `/v1/agents` gets exactly that one value.